**How long a Zoom access token lasts**

One hour is the validity period of a Zoom access token, according to the partner-built Zoom plugin's guide to creating a Zoom user and then a meeting. A token obtained once can therefore serve further REST API calls within that hour, with no need to request a new one each time. The guide turns this into one of its best practices: cache access tokens.